**What does Claude do for productivity on WRTN?**

Rewriting. WRTN, a consumer AI aggregator in South Korea and Japan, has Claude help users improve their written communication so that the language comes out more natural and polished. "We use Claude for rewriting," said Djay Lee, WRTN's CPO and co-founder, in Anthropic's customer case study. Lee attributed Claude's effectiveness at this job to its ability to understand and maintain context. Productivity is one of the three domains on WRTN's platform, the other two being companionship and entertainment.